**Q: I've always treated the average as the default summary for any column. I assume the statistical-analysis skill in Anthropic's Data Analyst plugin does the same?**

No, the statistical-analysis skill chooses the measure of center according to the data. It uses the mean for a symmetric distribution with no outliers, where the mean is the most efficient estimator. For a skewed distribution it uses the median, which is robust to outliers. Categorical or ordinal data gets the mode, described as the only option for non-numeric data.

A fourth case covers data that is highly skewed and also has outliers, with revenue per user as the skill's example. There it reports both the median and the mean, because the gap between the two numbers shows the skew.